A vice president of engineering at a media streaming company already reviews several measures of team performance each quarter. Now that her developers use an AI coding tool with its own usage numbers, she wonders whether those numbers should replace the ones she has.

Anthropic designed Claude Code contribution metrics, launched in public beta on January 29, 2026, to complement existing engineering KPIs (key performance indicators). The metrics track pull requests and code committed with and without Claude Code's help. Anthropic recommends using them alongside DORA metrics, sprint velocity, or other measures, with the aim of understanding directional changes from bringing Claude Code to a team.

She can therefore keep her current measures and add the contribution data beside them, reading the set together to see which way things have moved since the team adopted Claude Code.